A demo script for a server-cleanup agent ends early with no error, and the cleanup was never done. The developer assumed that an exit meant the job had finished.

The script is a shell loop over `ant beta:sessions:events stream` from Anthropic's `ant` CLI, following a Claude Managed Agents (beta) session. It exits through this branch:

```sh
session.status_idle|session.status_terminated) break ;;
```

That stops at `session.status_terminated` or at the first `session.status_idle`. An idle session can be waiting on the user: its `stop_reason.type` is then `requires_action`, as when a tool call is paused for approval. The loop breaks on that idle too.

To answer the paused call, the developer attaches an interactive terminal:

```sh
ant beta:sessions connect "$SID"
```

The input line shows **Allow tool call?** with **Yes**, **No**, and **No, and tell the agent why**. The CLI sends the choice as `user.tool_confirmation`.